Pointing an ordinary key at a different organization when listing who asked for a directory connector produces a 404, because such a key may name only its own organization. The exception is a `read:org_audit` or `read:compliance_org_data` key created for all of a parent's linked organizations. Keys with no organization of their own have to name one on every call. These rules govern the `organization_id` query parameter of List Connector Request Requesters, in the Claude API's Connectors API (beta, Claude Enterprise only, unavailable with HIPAA readiness enabled).